A management consultant preparing a workshop needs one example of a company that used AI across several kinds of work at once, rather than in a single pilot. Anthropic's case study on etoro, the social trading and investing platform, gives her one. According to that study, in 2026 etoro rebuilt its mobile app and built a new desktop platform for active traders, called etoro Edge, largely with Claude. It then carried the same way of working into two further areas: its internal agents and its brand. She can present it as four pieces: the app rebuilt on React Native in months instead of years, Edge launched in July, more than 20 agents built on Claude Code, and the "Know better" rebrand launched in ten weeks.